**Which part of an Agent Skill makes it discoverable to Claude, and what has to be in there?**

That is the `description` field in the YAML frontmatter of `SKILL.md`. A good one is specific, includes key terms, and covers two things: what the Skill does, and the triggers or contexts in which it should be used. Anthropic's Git Commit Helper example has both halves:

```yaml
description: Generate descriptive commit messages by analyzing git diffs. Use when the user asks for help writing commit messages or reviewing staged changes.
```

The opening sentence states the capability and the method, which is analyzing git diffs. The "Use when" sentence lists the situations that call for the Skill, with key terms such as "commit messages" and "staged changes". A description that has only one half is incomplete.